**`heartbeatMs` and intermediary idle timeouts in MCP**

`heartbeatMs` sets how long an `events/stream` push stream may stay silent before the server sends a keepalive in the Model Context Protocol Events extension (SEP-3415, created 2026-10-05). Client and server SHOULD each keep this interval below the idle timeouts of the intermediaries they know about. Examples are the server's load balancer and the client's egress proxy, which commonly close idle connections after 60 to 100 seconds.